**Set up automatically** is the option that starts the guided GitHub Enterprise Server setup for Claude Code on Team and Enterprise plans. An Owner reaches it by opening **Organization settings > Git providers**, finding the GitHub Enterprise section, and clicking **Connect**. If an instance is already connected, the button to click is **Add instance** instead.